A support engineer's tool crashes whenever a customer's query has a typo, because the tool reaches for rows that aren't there. It also needs to recognise a query that simply hasn't finished.

The snowflake-api reference in Anthropic's claude-tag-plugins repository explains both response shapes for the Snowflake SQL API v2. A `422` failure uses the same envelope as a success, but `data` is absent, `resultSetMetaData` may be absent, and `code`, `sqlState` and `message` carry the error. The tool should read those three fields and not assume rows or column metadata exist.

A `202` means execution is still in progress. Its body has `code: "333334"`, a `statementStatusUrl`, a `statementHandle` and a `message` like "Asynchronous execution in progress." For comparison, the reference's success example shows:

```json
"code": "090001",
"sqlState": "00000",
"message": "Statement executed successfully."
```